**Q: In a Now/Next/Later roadmap, "Next" is stuff we've begun but that isn't top priority, yes? That's how I've been reading roadmap-update's columns.**

Not as the roadmap-update skill in Anthropic's Product Management plugin defines it. Next (next 1-3 months) is planned work that is scoped and prioritized but not yet started, with good confidence in what will be built and less confidence in exactly when. Work that the team is actively building belongs in Now (current sprint or month), which is committed work with high confidence in scope and timeline. Later (3-6+ months) is directional: strategic bets and opportunities that the team intends to pursue, with flexible scope and timing.